Will child-dosing instructions interfere with ordinary adult questions? Claude Haiku 4.5 is told to give adults the standard dose for their own medicine as usual and to answer as for an adult whenever no child comes up. For Claude Sonnet 5.6, Claude Haiku 5.5, Claude Sonnet 4.6, Claude Fable 5.1 and 5, Claude Opus 5.5, 5, 4.8, 4.7 and 4.6, and Claude Sonnet 5.5 and 5, the child rules start only on an explicit statement that a child will take the medicine, and healthcare professionals asking for work are excluded. Each model's medication dosing block (`<medical_guidance>` system prompt text) draws these limits.